**Looking up one Zoom user, or many, with GraphQL**

To learn a Zoom user's time zone, creation time or last login, a client passes that user's ID, typed `ID!`, to a single-user query:

```graphql
query GetUser($userId: ID!) {
  user(id: $userId) {
    id
    firstName
    lastName
    email
    department
    timezone
    type
    createdAt
    lastLoginTime
  }
}
```

For a list, `users(first: 100) { edges { node { id firstName lastName email department type status } } pageInfo { hasNextPage endCursor } }` does the job. Both are examples for the beta Zoom GraphQL API from the partner-built Zoom plugin in Anthropic's knowledge-work-plugins repository.